**Q: How long should I budget for sales calls and contract redlines to get a BAA for Claude Enterprise?**

If your Claude Enterprise organization is eligible, you can skip that cycle. HIPAA can be enabled directly from organization settings with no sales or legal process, because the Business Associate Agreement (BAA) is built into the flow as click-to-accept. There's no separate document to sign and send back; when the Primary Owner clicks "Accept and Enable HIPAA," that click constitutes acceptance of the BAA. Redlines aren't part of this path, since the BAA offered through the self-serve flow is a standard agreement that can't be modified. You must still review the BAA and the Implementation Guide before accepting, as the transition is irreversible.